**Support conversation: a team logo upload that never appears**

*Developer:* Our agent uses the browser use tool, `browser_toolset_20260801`, on the Messages API to set a team logo. No upload member is ever offered.

*Engineer:* `file_upload` is disabled by default, along with `read_console`, `read_network`, and `javascript_exec`. Set `enabled` to `true` for it in the toolset's `configs`, and only because this task needs it.

*Developer:* Done. Can the call point at the file input's pixel position?

*Engineer:* No. `file_upload` takes only a `RefTarget`, a reference to an element, as do `form_input` and `scroll_to`. The five click members and `hover` take `Target`, meaning a coordinate or a reference. `left_click_drag`, `left_mouse_down`, `left_mouse_up`, `mouse_move`, and `scroll` are limited to `CoordinateTarget`.

*Developer:* How does the call name the file?

*Engineer:* With `paths` for files on your executor's filesystem, `document_ids` for documents that your application staged, or both together. One of the two must be present.

*Developer:* The file gets set, but the preview stays blank right afterward.

*Engineer:* The page may need time. `wait` pauses for `duration` seconds, 0 to 30, the range that `hold_key` also uses. Your executor has to validate that, since the API won't.

*Developer:* And if it is still blank after the pause?

*Engineer:* Enable the two diagnostic members. `read_network` gives one line per request, with method, URL, status, MIME type, and timing, so a failed upload request shows its status. `read_console` gives log, warning, and error lines. Each covers only what that tab gathered since the last read, so a second read doesn't repeat the first.

*Developer:* Anything before shipping?

*Engineer:* Modifying an account is a consequential action, so have your executor get human confirmation before such a call.